LlamaParse, which Claude can use through a plugin in the Claude marketplace, offers both parsing and extraction. Parsing turns an entire document into structured markdown, JSON, or HTML that is ready for downstream agentic reasoning. Extraction works from a defined schema of information and applies it to long documents, so that only what is relevant gets pulled out. Both appear in the plugin listing among LlamaParse's capabilities for document understanding.